**Q: New to this. Does an autonomous Claude monitoring loop need a long-lived session that somebody opens and babysits?**

It doesn't. In Stage 6 of Claude Academy's AI-native SDLC playbook, Claude runs stateless, either as a non-interactive step on a CI runner or as an Agent SDK service in a sandboxed container. Because the run is stateless and non-interactive, a loop can begin and end without anyone starting it.

You have three options for the trigger layer: a scheduled workflow in GitHub or GitLab, a webhook from your existing monitoring stack, or a cron job inside your network. In the playbook's example, a scheduled job runs the detection script each hour and starts Claude with the tools or routes of whichever tier the script prints.